# Reference card: reading the `/fork` confirmation in Claude Code

Running `/fork` copies the current Claude Code conversation into a background session and prints a one-line confirmation. Background sessions are managed in agent view (`claude agents`), which is in research preview.

## Parts of the line

| Part | Use |
| :- | :- |
| State, such as `session running` | Tells you what the copy is doing |
| Name of the agent-view row | Click it to switch into the copy |
| Session ID | Pass it to `claude attach <id>` |

Clicking the name has a side effect. The session you were in goes to the background, exactly as if you had pressed `←`, and agent view opens the copy's session.

## Endings of the line

**No location note.** The copy moves into its own git worktree before editing files, like any dispatched session.

**`runs in the origin tree`.** One cause is launching the session inside a linked worktree of a repository that has a main working tree. The copy starts in that main tree and follows the rule of creating its own worktree, but it isn't told to base its branch on yours. The note also appears when the session moved into its linked worktree after starting.

**`edits this checkout`.** Either you launched inside a worktree of a bare-repository layout, which leaves no main working tree to return to, or worktree isolation is turned off in a session that isn't inside a linked worktree. In the second case the copy changes the files you have open.

## The rule behind the notes

A copy is told to create its own worktree before changing code, unless it edits in place. Outside git, only a copy moved out of a hook-created worktree is told this, and without a `WorktreeCreate` hook it edits in place.